The `agent_toolset_20260401` entry in an agent's `tools` list can give a Claude Managed Agents (beta) research agent access to the web. Within it, `configs` carries one item enabling `web_fetch` and another enabling `web_search`. The toolset's `default_config` can set the permission policy to `auto`. Passed to `client.beta.agents.create` in the Python SDK, it looks like this:

```python
tools=[{"type": "agent_toolset_20260401",
        "default_config": {"permission_policy": {"type": "auto"}},
        "configs": [{"name": "web_fetch", "enabled": True},
                    {"name": "web_search", "enabled": True}]}]
```